# Decision guide: `oauth` keys for a `managedMcpServers` entry in Claude Desktop

In an MDM or bootstrap configuration, each remote MCP server that Claude Desktop offers to users is an entry in `managedMcpServers`. Four questions determine its `oauth` keys.

**Can Claude Desktop register itself?** If the identity provider supports dynamic client registration, one key is enough:

```json
"oauth": true
```

Claude Desktop then creates its own public client and lists a single redirect URI for it, normally `http://127.0.0.1:53280/callback`. The same behavior applies implicitly to an `http` or `sse` entry that has no `oauth`, no `headersHelper` and no `Authorization` header, once its server asks for authentication.

**Did you register the client yourself?** Put its ID in `oauth.clientId`. Add `oauth.callbackHost` if its redirect URI uses `localhost`, and `oauth.callbackPort` if it uses another port.

**Do you want to name the authorization server?** Together with `oauth.clientId`, choose one of three forms:

| Form | Keys |
| - | - |
| Microsoft Entra ID tenant | `oauth.tenantId` and `oauth.scope` |
| One authorization server | a single `oauth.authorizationServer` entry |
| Explicit endpoints | `oauth.authorizationUrl` and `oauth.tokenUrl` |

Listing several `oauth.authorizationServer` entries has a different effect: the server that Claude Desktop discovers has to match one of them.

**Should Microsoft Entra ID sign-in go through the OS identity broker?** Set `oauth.authFlow` to `broker` and supply `tenantId`, `clientId` and `scope`. A device that lacks the broker uses the browser instead, so leave the redirect URI registered. The `broker` setting works only for commercial and Microsoft 365 GCC tenants; it doesn't cover GCC High or DoD tenants.